**Upgrading models without losing bulk processing**

*Our pipeline submits batches on Claude Sonnet 4.6, and we'd like to try Claude Opus 5.6. I expect newer models get batch support late. Do I need to wait?*

There is nothing to wait for. Batch processing is available on every Claude model, so the Message Batches API, which runs Messages requests asynchronously at 50 percent lower cost, accepts Claude Opus 5.6 (`claude-opus-5-6`) as well as Claude Sonnet 4.6 (`claude-sonnet-4-6`).

An optional add-on has a narrower reach. Extended output, a batch-only beta enabled by the `output-300k-2026-03-24` header, raises the `max_tokens` cap from 128,000 to 300,000. On Claude Opus 5.6 and Claude Sonnet 5.6, a request for more than 128,000 output tokens fails even with that header, and the error might not appear until the batch ends.